**`additionalContext` in a Claude Code PostToolUse hook**

`additionalContext` is an output field available to Claude Code `PostToolUse` hooks, the handlers that run after a tool completes. Its value is a string, and Claude Code adds that string to Claude's context alongside the tool result. The field goes inside `hookSpecificOutput`, next to the event name:

```json
{
  "hookSpecificOutput": {
    "hookEventName": "PostToolUse",
    "additionalContext": "Additional information for Claude"
  }
}
```